**Briefing for engineering leaders: coding agents in the 2026 State of AI Agents Report**

*Adoption.* Anthropic's 2026 State of AI Agents Report found that more than 9 in 10 organizations used AI to assist with coding. Most had gone further: 86% had moved beyond experimentation and were deploying AI coding agents for production code. Enterprises led at 91%, compared with 83% for small and mid-sized businesses.

*Delegation.* At 42% of organizations, coding agents were trusted to lead development, with humans in the loop to review code and set strategy. That share was 47% at enterprises and 39% at both mid-market companies and startups and SMBs. The report calls this a meaningful shift in how engineering teams are structured and how code gets written.

*Other uses.* Organizations also reported using coding agents in these ways:
- 40% to build complete features with limited human review
- 35% to guide critical architecture decisions
- 35% to write boilerplate code and suggest code snippets
- 32% to write small code snippets and get code suggestions

*The report's interpretation.* According to the report, organizations that adopt coding agents strategically are accelerating delivery timelines, optimizing engineering resources and freeing developers for higher-value architectural and problem-solving work. It also draws attention to the split between organizations that trust agents to lead and those that use them to assist. The report reads that split as significant upside for organizations that invest early in building expertise and establishing best practices.